An integration that favors simple implementation, and can tolerate more API calls and added latency, fits the approach called polling, where the client checks the API repeatedly. One that needs updates immediately, and can take on validation, idempotency handling and retry logic for failed deliveries, fits webhooks. Anthropic lays out this trade-off in its October 27, 2025 article "How to integrate APIs seamlessly."